# Reference data, cached enrichment and MCP servers compared

The fraud-detection skill in Anthropic's anthropics/healthcare repository works with outside information in three ways. Two are local caches; the third is a set of live servers that the deterministic pipeline does not rely on. `$CLAUDE_HEALTHCARE_DATA` below is the data root, which defaults to `~/.claude/data/healthcare`.

| | Reference data | Enrichment | Bundled MCP servers |
|---|---|---|---|
| Contents | NCCI/MUE, LEIE, PFS, enrollment | ICD-10-CM, CMS Coverage (LCD/NCD), NPI Registry | CMS Coverage, ICD-10, NPI Registry |
| Fetched by | `scripts/fetch-reference.js` | `scripts/fetch-enrichment.js` | not fetched into the cache |
| Loaded by | `scripts/reference-data.js` | `scripts/enrichment.js` | not loaded by the pipeline |
| Location | `$CLAUDE_HEALTHCARE_DATA/fraud-detection/data-cache/reference/` | `$CLAUDE_HEALTHCARE_DATA/fraud-detection/data-cache/enrichment/` | bundled with the healthcare plugin |

Reference data is the public rulebook that detectors cite against. It is versioned by date-of-service quarter, for example `2026q3`.

Enrichment adds context from three sources, each with its own job. ICD-10-CM, taken from NLM Clinical Tables, supplies code validity and descriptions. CMS Coverage provides LCD/NCD material as a cached medical-necessity policy index, and it feeds the adjudication of D4 findings, one of the finding types that require judgment. The NPI Registry gives provider taxonomy and status.

The MCP servers cover the same three subjects as the enrichment cache, but the skill treats the local files as canonical. Because the deterministic pipeline reads cached files, the skill describes it as having "no runtime auth, no drift, fully reproducible". The servers are reserved for interactive exploration during the Adjudicate and Synthesize stages, and the pipeline does not depend on them.